**Q: I counted five skills in the SEO Optimize Listing for Etsy plugin for Claude. Is that right, and what are they called?**

Yes, there are five. The Claude marketplace page for SEO Optimize Listing for Etsy names them as `category-and-attributes`, `check-listing-seo`, `improve-description`, `optimize-many-listings` and `write-title-and-tags`.

Each skill covers one job. The first checks an Etsy listing's category and fills in attributes. The second reviews one listing's SEO (search engine optimization) without rewriting it. The third rewrites the description. The fourth improves titles, tags and descriptions across many listings at once. The fifth writes or improves a title and its 13 tags. The plugin also includes the Makebox connector.